**A long-lived session still behaves like the old coordinator**

A Claude Managed Agents (beta) session was opened on Monday, and on Tuesday its agent was upgraded from `coordinator` to `multiagent_20261001`. The session shows none of the new abilities, such as starting background workflow runs. This is expected and does not mean the update failed. Sessions that predate a change of type hold on to the `multiagent` block they already had, and the replacement sent in `agents.update()` never reaches them.